The memory tool of the Claude API, which lets Claude keep files that persist across conversations, fits three use cases. First, it maintains project context over multiple agent sessions. Second, it lets lessons drawn from earlier interactions, decisions, and feedback be applied to new tasks. Third, it supports building a knowledge base that grows over time. All Claude 4 and later models can use the tool for these purposes.